A developer who wants a feature of the Zoom Windows Meeting SDK does not construct an object for it. The developer begins at a root service and moves down a tree of singletons until reaching the interface for that feature, for example from `IMeetingService` to `IMeetingAudioController` in order to mute audio. This design is called a service locator pattern. It is explained in "Singleton Hierarchy: Navigation Guide", a document that ships with the partner-built Zoom plugin in Anthropic's knowledge-work-plugins repository on GitHub.